**The `cmd` check for `rd`, `rmdir`, `del` and `erase` in Claude Code**

`rd`, `rmdir`, `del` and `erase`, when Claude runs them through `cmd` from the PowerShell tool, are denied by default if they target a system path. System paths are the filesystem root, drive roots, the top-level directories of either, and your home directory. The denial applies in every permission mode and comes without a prompt. It requires Claude Code v2.1.283 or later. This command is denied:

```powershell
cmd /c rd /s /q C:\Users
```

Setting `CLAUDE_CODE_DISABLE_POWERSHELL_CMD_RM_DENY=1` in the launch environment turns the check off.